**I assume pitching a brand-new skill for the TRES Finance plugin gets the same questions as asking for a feature. Right?**

They get separate question sets in the `tres-request-skill-update` skill, which collects feedback on the TRES Finance plugin for Claude Code. Feature requests and improvements share one set: Claude asks what problem the change would solve, how you handle it today without the feature, what the ideal experience would look like, and how often you run into the need.

New skill ideas have their own set. Claude asks what workflow or task the skill would automate, who on your team would use it and how often, and for a walk-through of a concrete example. It also asks what data source the skill would need: the TRES MCP, an external API or local files.